**There seem to be two knobs for trimming Claude's latency: effort and thinking. Which should I touch first?**

Begin with effort. Lowering it gets you faster or cheaper responses on the Messages API while thinking stays available, so Claude can still reason through the occasional hard request. Turning thinking off through `thinking.type` gives that up for the request. The second argument is compatibility: many models don't allow thinking to be turned off. Claude Sonnet 5.6, for example, always thinks, and code that turns off thinking fails on such a model, while low effort works on both kinds. Move on to turning thinking off after you've measured that a short task remains too slow at `low` effort.